**Q: I'm building a mock for our tests and need a realistic success payload for removing an organization member with the Claude API. What does the JSON look like?**

Here is an example 200 response from the Remove User endpoint, `DELETE /v1/organizations/users/{user_id}`:

```json
{
  "id": "user_01WxYzAbCdEfGhJkMnPqRsTu",
  "type": "user_deleted",
  "user_id": "user_01WxYzAbCdEfGhJkMnPqRsTu"
}
```

In your mock, give `id` and `user_id` the same user ID, because the two fields always match. Keep `type` fixed at `"user_deleted"`, the value it always has for Users. The `id` field is deprecated, so have your test assertions read `user_id`.